**Incident review: the renamed prefix**

**Background.** A platform team runs a self-hosted Claude Managed Agents server with a `secret_store` section, so the secret of each new vault credential goes to HashiCorp Vault and the database holds only a reference:

```yaml
secret_store:
  type: hashicorp_vault
  address: https://vault.internal:8200
  prefix: cma-server/prod/
  approle:
    role_id: <role-id>
    secret_id_file: /run/vault/secret-id
```

**What happened.** A second group asked to use the server, and neither group was supposed to reach the other's credentials. An engineer edited `prefix` to a group-specific name as a first step toward splitting them. The server then stopped finding every secret that it had written under `cma-server/prod/`.

**Recovery.** Putting the old prefix back fixed it. Restoring the old values is the only thing that lets the server find those secrets again.

**Findings.**

1. `prefix` is one of several settings to pick once. The same loss follows an edit to `type`, `region`, `project` or `vault_url`, or to the optional HashiCorp Vault settings `mount` and `namespace`. Pointing `address` at a different Vault does it too, and so does deleting the `secret_store` section.
2. The edit could not have separated the groups anyway. A single identity reads everything under the prefix. Separation takes one deployment per group, each with its own identity and its own prefix or key vault.
3. The second group also wanted environment variable credentials, which leave only a placeholder in the sandbox while the egress gateway adds the real value to requests for the credential's listed hosts. Its new deployment needs the gateway on, since the server accepts such credentials only then.